# Review notes: adding a server to a Docker Compose MCP tunnel

**Change under review.** A Claude Enterprise MCP tunnel runs on Docker Compose. The author added one new name under `servers` in `config/tunnel-client.yaml`, touched no other file, and attached log excerpts from the tunnel client and from the proxy, the component that forwards requests to MCP servers.

**Blocking: the route is missing.** The proxy's log shows `no route for host`. On Docker Compose, every name under `servers` in `config/tunnel-client.yaml` needs a matching route in `config/mcp-proxy.yaml`. Add the route, then apply the change, as you must after editing any setting.

**Blocking: the handshake error needs a check.** The excerpt also contains `refused inner TLS handshake`. That log line carries a `tunnel_domain` value. Compare it with the tunnel's page in claude.ai, and if the two differ, correct the wrong tunnel domain or ID.

**Not blocking: the repeated warning.** The author flagged `connection from a non-loopback address` on every request. Docker Compose installs log it for each request, and it is expected when `peer_addr` is the address of the `tunnel-client` container, so verify that address. The reading would differ on Helm, where the warning means that something besides the pod's tunnel client reached the proxy. There you would confirm that `networkPolicy.ingress.enabled` is `true` and that the network plugin enforces NetworkPolicy.

**For later additions.** If the tunnel client's log ever shows `exceeds limit 100`, the route limit has been passed. The options are removing routes, moving some to another tunnel, or asking the Anthropic account team about the limit.

**If this moves to Helm.** Startup errors from a new pod appear in its `check` container, so look there first.